**Quick availability check before we plan a sprint: where can we run Claude Managed Agents event deltas, which header, and what about retention?**

Event deltas, the live preview of an agent's response text, are in beta on four platforms: the Claude API, Amazon Bedrock, Claude Platform on AWS, and Claude Models on Google Cloud (Anthropic managed). The beta header value is `managed-agents-2026-04-01`. On retention, the feature is not eligible for ZDR, with one exception: self-hosted Managed Agents under Legacy ZDR. Sessions are stateful resources, and their transcripts persist until you delete them, so removing a transcript is a step that you take yourself.